Canvas-design, from Anthropic's anthropics/skills repository, describes canvas creation as the step where Claude expresses a previously written design philosophy as an artwork. The target is museum or magazine quality. Claude is told to create one single-page, highly visual, design-forward PDF or PNG, unless the user asks for more pages, and generally to use repeating patterns and perfect shapes.